# Troubleshooting: Surprises After Moving to MCP Revision 2026-07-28

These entries cover questions that arise when a Model Context Protocol (MCP) implementation is updated to specification revision 2026-07-28.

## An older `schema.json` allows only integers for minimum, maximum, and default

**Cause:** The schema generator had been run with `--defaultNumberType integer`. As a result, `schema.json` described minimum, maximum, and default as integers, while the TypeScript definition typed them as `number`.

**Fix:** Use the `schema.json` of revision 2026-07-28, which corrected the mismatch. The three fields are `number` there and are no longer limited to integers.

## The authorization server has no support for Client ID Metadata Documents

**Cause:** Revision 2026-07-28 made Client ID Metadata Documents the favored way for a client to register and deprecated the OAuth 2.0 Dynamic Client Registration Protocol for that purpose. The server in question does not offer the favored mechanism.

**Fix:** Register with Dynamic Client Registration. It was kept available precisely for backwards compatibility with authorization servers that lack Client ID Metadata Document support. Where the documents are supported, prefer them.

## `"thisServer"` or `"allServers"` appears as deprecated

**Cause:** These two values of the `includeContext` field were soft-deprecated as of protocol version `2025-11-25`. SEP-2596 moved them to the formal Deprecated state in revision 2026-07-28.

**Fix:** Either omit `includeContext` or set it as follows:

```json
{ "includeContext": "none" }
```

The two values will be removed no later than the Sampling feature, so their removal may come before Sampling's or together with it.